**Q: I ran the end-to-end eval from the Claude Cookbook's Retrieval Augmented Generation (RAG) guide and got a wall of XML-looking text. What am I looking at?**

That text is the judge's verdict on each question. In the guide, published July 2, 2024, a judge model compares the Generated Answer from the RAG pipeline with a reference Correct Answer. It writes its reasoning in an `<explanation>`, then gives an `<is_correct>` value of true or false:

```
<content>
<explanation>The Generated Answer is correct. ...</explanation>
<is_correct>true</is_correct>
</content>
```

Running accuracy is printed as questions are processed:

```
Processed 70/100 questions. Current Accuracy: 0.7571
```

The recorded run used Claude 3 Haiku for generation and Claude 3.5 Sonnet as the judge, so expect different absolute values on current models.